**The agent mangled a notes file and I'd like to see the good copy from before. I know which version it was. What's the call?**

Retrieve that version directly. In a Claude Managed Agents memory store (public beta), a memory version is an immutable snapshot identified by a `memver_...` ID, and the Python SDK fetches one by that ID together with the store's ID:

```python
version = client.beta.memory_stores.memory_versions.retrieve(
    version_id, memory_store_id=store.id
)
print(version.content)
```

`version.content` holds the text from that snapshot. Note that the method sits under `memory_versions`; `memories.retrieve` always returns the current head, which in your case is the mangled text. One exception applies: a version that has been redacted has had its `content` cleared, so its text is no longer there to read.